When a batch of beer tastes wrong, a home-brewing app walks through possible causes. Its developer wrote a rule that grants more reasoning room for vague complaints and less for obvious ones, and he wonders whether the rule survives an upgrade from Claude Haiku 4.5 to Claude Haiku 5.5.

The two models control thinking differently. Claude Haiku 4.5 uses manual extended thinking: the request sets `thinking.type: "enabled"` and supplies a token allowance in `budget_tokens`. It supports neither adaptive thinking nor the effort parameter, so his rule is how the amount gets chosen there.

Claude Haiku 5.5 uses adaptive thinking, in which the model decides how much to think, steered by effort. On the Claude API, effort defaults to `medium` for Claude Haiku 5.5. After migrating, effort is the setting he uses to steer how much the model thinks.